**Q: With project documents in Anthropic's Compliance API, I believe the bare document path gives the content and you have to add `/metadata` to skip the body. Do I have that right?**

A: Yes. The base path is the Get project document content endpoint, which returns detailed information for a specific project document. The `/metadata` variant returns the document's metadata without the content body. A `DELETE` on the base path deletes the document for compliance purposes.

```
GET    /v1/compliance/apps/projects/documents/{document_id}
GET    /v1/compliance/apps/projects/documents/{document_id}/metadata
DELETE /v1/compliance/apps/projects/documents/{document_id}
```

This layout differs from that of chat files, where `GET /v1/compliance/apps/chats/files/{claude_file_id}` returns metadata and the `/content` suffix downloads the bytes.